Every meal plan that a recipe app generates with Claude adds encrypted files to a bucket in the developer's own cloud account. She can't read them, and she wonders whether they accumulate forever.

Those files are Sealed Safety Data, part of Enterprise Frontier Safeguards (EFS), which is in beta. Sealed Safety Data consists of prompts, responses, and model reasoning, encrypted in Anthropic's format for automated safety monitoring. Her team can't read it, even in storage that it owns.

The data stays in her bucket only for a limited number of days after the request is sent. EFS calls that time the retention period, and it is up to 28 days. Removal can trail that period: a Google Cloud Storage bucket permanently removes an object at least a day after deleting it, and on Claude Platform with Amazon S3, old versions and some objects stay longer.